# Onboarding note for a new teammate: our morning triage agent

Welcome. The triage agent you asked about has no trigger code of ours behind it. It is a scheduled deployment, a beta feature of Claude Managed Agents in which a cron schedule fires the agent and every firing opens its own session autonomously. We reach for it whenever work repeats on a known rhythm, whether hourly, nightly or weekly.

The Python SDK call that set it up:

```python
deployment = client.beta.deployments.create(
    name="Morning triage",
    agent=agent.id,
    environment_id=environment.id,
    async_tools={"type": "enabled"},
    initial_events=[
        {
            "type": "user.message",
            "content": [{"type": "text", "text": "File and escalate overnight tickets."}],
        },
    ],
    schedule={
        "type": "cron",
        "expression": "30 6 * * *",
        "timezone": "America/Los_Angeles",
    },
)
```

Three habits are worth copying when you write your own.

First, treat `expression` and `timezone` as a pair. The expression is cron, the timezone is an IANA identifier, and nothing finer than a minute can be scheduled.

Second, keep the `async_tools={"type": "enabled"}` line on any new deployment. It gives each run's session async tools. Be aware that async tools change how a client answers calls.

Third, look at `schedule.upcoming_runs_at` in the response before calling the job done. That field lists the next fire times in UTC, so convert them back to local time and check that they match your intent. As a reference point, `"0 20 * * 5"` in `America/New_York` can yield `"2026-05-09T00:00:00Z"` as its first entry, followed by `"2026-05-16T00:00:00Z"` and `"2026-05-23T00:00:00Z"`.